**CRM records through @claude**

Customer relationship management (CRM) data can be reached by the @claude agent (Claude Tag) in either of two systems. A workspace that needs to query records, describe schema, send composite requests or perform CRUD (create, read, update, delete) operations on objects installs the salesforce plugin. One that works with contacts, companies, deals, tickets, associations and CRM search installs the hubspot plugin. Both are distributed in Anthropic's claude-tag-plugins repository.